**Is there anything in the federation issuer list about polling? I'd like to see failure counts and fetch times.**

Look at `poll_status`. In the example response of the Claude API's List Federation Issuers endpoint (`GET /v1/organizations/federation_issuers`), an issuer in the `data` array carries a `poll_status` object with three fields:

```json
{
  "poll_status": {
    "consecutive_failures": 0,
    "last_fetched_at": "2019-12-27T18:11:19.117Z",
    "next_poll_at": "2019-12-27T18:11:19.117Z"
  }
}
```

There, `consecutive_failures` is a number (0 in the sample), while `last_fetched_at` and `next_poll_at` are timestamps. Calling the endpoint takes an OAuth access token with the `org:admin` scope, and Admin API keys are not accepted.